**Same model, different default level**

A team that moves a workload from the Claude Messages API to Claude Managed Agents may find the model running at another effort level when no value was given, since the two products' defaults diverge for some models. Effort is always on in Managed Agents, so some level is in force either way. To choose it, set `effort` on the model object of the agent, or supply it through the model override of a session.